Letting Claude acquire tools on demand avoids loading every definition up front. The Python Claude Cookbook recipe on embedding-based tool search, dated November 24, 2025 and configured with `claude-sonnet-5-5`, builds this as a client-side loop: Claude notices it is missing a capability, searches for one, receives matching tools in the search result, and uses them immediately. The tool that Claude calls for that search is a meta-tool named `tool_search`.